**`input_params`, `command` and `file_path` in a Python handler**

`input_params`, `command` and `file_path` are the three variables that a sample Python handler for the Claude API text editor tool sets up first. `input_params` takes the `input` of the `tool_use` block, where Claude's arguments are. The other two are read from it with `.get`, each defaulting to an empty string. A `match` statement then selects the file operation.

```python
def handle_editor_tool(tool_call):
    input_params = tool_call.input
    command = input_params.get("command", "")
    file_path = input_params.get("path", "")

    match command:
        case "view":
            pass  # Read and return file contents
        # Cases for "str_replace", "create" and "insert" follow
```